**Workspace membership in the Anthropic Terraform provider**

The Anthropic Terraform provider manages an Anthropic organization and its Claude Managed Agents resources as code. It is installed from the Terraform Registry under the source address `anthropics/anthropic`, which is the only official address for it. The provider is public beta software, and Anthropic warns that continued development may bring breaking changes that require updates to a configuration.

Among its resources is `anthropic_workspace_member`, which stands for one user's membership in one Workspace. Three arguments define that membership. All three are strings, and all three are required:

- `user_id` is the ID of the User.
- `workspace_id` is the ID of the Workspace.
- `workspace_role` is the role of the new Workspace Member.

The role is chosen from a fixed list of four values: "workspace_admin", "workspace_developer", "workspace_restricted_developer" and "workspace_user". One role is ruled out by name, since `workspace_role` cannot be `workspace_billing`. A configuration that needs to add someone to a Workspace through this resource therefore picks one of the four listed values.

Beyond its three inputs, the resource exposes a single read-only attribute, `id`, of type String. Being read-only, it is not written in the resource block. Its value is the ID of the User, the same thing that the `user_id` argument describes. The `id` of a workspace member is thus neither the ID of the Workspace nor a separate identifier for the membership.

The schema of `anthropic_workspace_member` lists no optional arguments, so it consists of those three required strings and the one read-only `id`.